A wholesale coffee roaster's account managers work through café owners' support requests in batches, a few times each day. The developer helping them wants his own code to decide when tickets get sorted by Claude, instead of waiting for a signal from the help desk.

A pull-based integration of Claude ticket routing works this way. His code pulls the latest tickets from the support ticket system on a schedule that he sets, and it routes them at pull time. Each run fetches what is new, has Claude classify the intent of each ticket, and sends the ticket to its destination.

He needs to wrap the script in a service, and the help desk's APIs must allow this design. The schedule deserves care: pulling too often might make unnecessary calls to the ticket system, while pulling too rarely might make routing overly slow.